A warehouse manager writes, "How many pallets arrived this morning?" and the answer lives behind an internal API that does not read English sentences. Something has to link the plainly worded request to the system able to fulfill it, whether that system is an API, a database or a filesystem. For applications on the Claude API, that bridge is tool use.